A contractor is handing over an auction house's integration between Claude and its lot-catalog tools. Nobody on staff edits firewalls, and she wants rules that will survive after she leaves.

The tunnel client of an MCP tunnel in Claude Enterprise connects to `elm.relay.anthropic.com` and `maple.relay.anthropic.com` on 443 TCP. If the firewall lists those names individually, someone must update it when a hostname is added. Anthropic gives notice before it adds one.

Where the network filters by wildcard, she can allow this pattern in place of the two names:

```
*.relay.anthropic.com
```

An added hostname under that pattern then needs no firewall change. The wildcard stands in only for the two tunnel client hostnames, so `api.anthropic.com`, which the setup component uses, keeps its own rule.